The `web_search` entry of the agent toolset is where web search is configured on Claude Managed Agents. It takes the domain filters `allowed_domains` (results only from these domains) and `blocked_domains` (no results from these domains). It also accepts `user_location`, which localizes results. In the Messages API the same fields go on a `web_search` tool in the request's `tools`, while Managed Agents has web search on by default in its toolset.